Kwame, an administrator at a professional training firm, is preparing a review of the past half-year. He wants the meetings that were held and, for each one, who attended and for how long.

The two halves of his request have different limits. According to the Zoom plugin's minutes-calculation guide (anthropics/knowledge-work-plugins), the Zoom Reports API retains meeting data for 12 months but participant data for only 1 month:

| Data Source | Retention Period |
|---|---|
| Reports API (meetings) | 12 months |
| Reports API (participants) | 1 month |

A meeting from five months ago is therefore within the stated retention, while its participant-level detail is not. Kwame can build the meeting list for the whole half-year from the Reports API, but attendee detail only for the latest month. For later reviews, the firm has to save participant data within that month.